# Threat model: CA keys and impersonation in a Claude Enterprise MCP tunnel

The Helm chart deployment steps for a Claude Enterprise MCP tunnel produce a reference deployment, and adapting it to your organization's security requirements is your responsibility. One input to that work is where the key of the certificate authority (CA) ends up. The CA signs the server certificate of the stack's proxy (`mcp-proxy`), and each of the three certificate options exposes something different.

**Setup token.** An Owner's setup token lets the stack's setup component create a CA and add it through the tunnel certificate API, which is in beta. The setup component runs at the start of the install and saves its CA and the server certificate in the `mcp-tunnel` Secret. Read access to the namespace's Secrets is therefore read access to the CA key.

**Your own CA.** You create the CA, but its key still goes into the deployment. Whoever can read the namespace's Secrets on Kubernetes, or `data/` on Docker Compose, can read it. For that reason your company CA stays out: make a CA that serves only this tunnel, in a new, empty directory. Once the CA's Secret (`tunnel-ca`) exists, move `ca.key` from the directory where you created it to your secrets manager. If the CA was a reused one, delete your working copy of `ca.key`.

**Your own server certificate.** The CA key stays out of the deployment, and the risk moves to issuance. A person who holds a connect token and can obtain a certificate for your tunnel domain from your CA can impersonate your proxy. Dedicate the CA to the tunnel.